**Worked example: picking an Arcjet skill for an LLM endpoint**

A developer runs an HTTP endpoint that passes user text to a large language model (LLM), plus a queue worker that processes follow-up jobs. She wants prompt injection covered and requests rate limited. She has the Arcjet plugin, a security plugin from the Claude marketplace, and reads through its skills.

**First candidate.** The skill add-ai-protection seems to describe her project. It adds security protection to AI/LLM endpoints and to non-HTTP code paths, and it names prompt injection detection, PII (personally identifiable information) blocking and token budget rate limiting. Its description, however, begins with "Deprecated: use the `arcjet` skill instead."

**Other candidates with similar names.** She looks at add-guard-protection and add-request-protection next. Both carry the same deprecation notice, which makes three deprecated skills that all point to one replacement.

**Checking the replacement.** The `arcjet` skill adds Arcjet security protection to HTTP routes, AI agent tool calls, MCP (Model Context Protocol) servers, background jobs and queue workers. Her endpoint is an HTTP route and her worker is a queue worker, so both places are on its list. The skill's coverage includes prompt injection and rate limiting, the two protections she came for, as well as bot detection and email validation.

**Result.** She uses the `arcjet` skill for both the endpoint and the worker and leaves the three deprecated skills aside.